**Troubleshooting: the Connect workload test never sees a token exchange**

*Context.* In Workload Identity Federation (WIF) for the Claude API, a workload trades a JWT from its identity provider for an Anthropic token. The Claude Console's Connect workload wizard creates an issuer (the registered provider), a service account (the workload's identity) and a federation rule (the link between them), then waits for an exchange to succeed.

**The listening window closed.** The wizard watches for 15 minutes after it creates the resources, and your workload has to trigger an exchange during that time. An expired window deletes nothing: issuer, service account and rule all persist. Open the federation rule's detail page, rerun the test there and trigger the exchange again.

**The JWT does not pass verification.** The Anthropic SDK posts the JWT to `POST /v1/oauth/token` with the RFC 7523 `jwt-bearer` grant. Anthropic then verifies it against two things, the issuer's JWKS (public key set) and the rule's match conditions, so inspect both. A working exchange returns a short-lived token beginning `sk-ant-oat01-`, acting as the rule's target service account, in a response shaped according to RFC 6749 §5.1.

**The key URLs are wrong or unreachable.** The wizard's optional **Verify issuer** step exists to catch this class of error. It dry-runs the issuer configuration before any resource is created and confirms that Anthropic can both fetch and parse the JWKS at the URLs entered. Use it when setting up an issuer so that reachability mistakes appear before the connection test.

**The workload does not call the Claude API directly.** WIF setup covers direct callers. Traffic sent to a cloud platform's own Claude endpoint uses that platform's credentials; Claude Models on Google Cloud (Anthropic managed) authenticates with Google Cloud credentials.